Legal teams keep their documents in different places: one may use Box, another Egnyte, and a third some other storage provider with an MCP server. So that one set of files can refer to any of these, the Legal Productivity Plugin in Anthropic's knowledge-work-plugins repository writes `~~cloud storage` instead of a product name. This follows a general convention, `~~category`, in which two tildes and a category name mark whichever tool the user has connected for that category.